**Where a pattern like `src/**/*` starts counting from**

Marcus, a freelance developer, keeps one rule in a client's repository and another in his home directory, both limited to `src/**/*`. He isn't sure which folder `src/` is measured from, and he nearly wrote absolute paths to be safe.

Claude Code resolves every pattern in a rule's `paths` frontmatter field relative to that rule's base directory, and the base depends on the kind of rule. A project rule uses the directory that contains the rule's `.claude` folder. For `shop/.claude/rules/style.md`, the base is `shop/`, so the pattern covers `shop/src/`. A user-level rule, which is a personal rule kept in `~/.claude/rules/`, uses the session's primary working directory instead. Marcus's personal rule therefore matches the `src/` under the primary working directory of whichever session he is in, while the client's rule stays anchored to the folder holding its `.claude` directory.